Subdirectory `CLAUDE.md` files and path-scoped rules still apply to Claude Code subagents that skip CLAUDE.md at startup. That group includes the built-in Explore and Plan agents and any subagent with `omitClaudeMd` set. When one of them works with files in a subdirectory, that subdirectory's `CLAUDE.md` loads, and so do the path-scoped rules that match.